**I negotiate AI vendor contracts. Which of our positions does the AI Governance plugin capture in its profile?**

Six contract terms appear in the Vendor AI governance section of the practice profile template for ai-governance-legal, the AI Governance plugin in Anthropic's claude-for-legal repository. They are data use, auditability, liability for AI outputs, incident notification, human review rights and model change notification. For each term, the table has columns for the company's standard, an acceptable fallback and a "Never" position. The placeholders for data use illustrate the pattern: no training on our data without opt-in as the standard, limited retention for safety only as the fallback, and unrestricted training on our inputs as the "Never". A separate entry, "The one thing", names the vendor AI term that is an automatic no.